On an Ubuntu or Debian machine, the way to get Claude's desktop application is to install it with apt or with a .deb package. What gets installed is Claude Desktop for Linux, which is still a beta release. Claude Code appears inside the Claude Desktop app as the Code tab.